**My Zed keymap is heavily customized and commented. Will Claude Code's `/terminal-setup` wreck it?**

Your other keybindings and comments are kept. In Zed, `/terminal-setup` updates `keymap.json` in place. When the keymap already has bindings and none of them is a Terminal `shift-enter`, Claude Code first backs the file up to a copy in the same directory, with a name such as `keymap.json.1a2b3c4d.bak`. It then merges the Shift+Enter binding into your keymap.

There are exceptions. If Claude Code can't read or parse the keymap, can't make the backup, or can't verify the merged result, it leaves the file unchanged and prints the keybinding block for you to add. A symlinked keymap also needs the binding added by hand.